For a game studio's playtesting agent, a developer has begun sketching custom "save note" and "load note" tools so that findings survive from one run to the next. Claude Managed Agents makes those tools unnecessary. A memory store (public beta) is a collection of text documents that persists across sessions, and it reaches the agent as files.

The store goes in the session's `resources[]` array when the session is created. In this Python example, `agent`, `environment` and `store` were created earlier:

```python
session = client.beta.sessions.create(
    agent=agent.id,
    environment_id=environment.id,
    resources=[
        {"type": "memory_store", "memory_store_id": store.id}
    ],
)
```

The attached store is mounted into the container as a filesystem directory. The agent reads and writes it with the ordinary file tools, and a system-prompt note tells the agent that the mount is there.